**Exec summary skill in AI Visibility - Automations.app? What does it cover?**

The skill is ai-visibility-executive-report. According to the listing for AI Visibility - Automations.app, a plugin in the Claude marketplace on claude.com, it prepares an evidence-linked briefing, one whose content is tied to evidence. The briefing keeps four things separate: presence, citation, factual accuracy and next actions. Presence is thus reported apart from citation, both are reported apart from factual accuracy, and next actions are set out on their own. Reporting across AI assistants is one of the topics that the listing names for the plugin's 14 evidence-based skills.